A session that cost $2.42 USD without pauses rose to $4.50 when 10% of turns waited 6 minutes, and to $22.89 when every turn did. Those figures are for a plain 5-minute prompt cache. The 1-hour cache barely moved across the same schedules ($3.09, $2.96, $3.01). Adding keep-alive requests, `max_tokens: 0` calls on the unchanged prefix every 4 minutes, to the 5-minute cache gave $2.29, $2.36 and $2.62. The numbers come from Anthropic's 20-issue triage measurement on Claude Fable 5.1, dated August 26, 2026.